**I assumed Zoom Cobrowse masking could target particular fields by CSS selector. Is that right, and can both sides draw at the same time as masking is on?**

That's right, and the complete customer example in the Zoom plugin's Cobrowse get-started guide combines the two. Its settings for the Zoom Cobrowse SDK turn on drawing for the agent and the customer, and mask only selected fields:

```javascript
const settings = {
  allowAgentAnnotation: true,
  allowCustomerAnnotation: true,
  piiMask: {
    maskType: "custom_input",
    maskCssSelectors: ".sensitive-field"
  }
};
```

With `maskType` set to `"custom_input"`, the `maskCssSelectors` value names which elements get masked. The selector `.sensitive-field` is a sample value, so substitute one that matches your own markup. This object is passed to `ZoomCobrowseSDK.init` on the customer page.